**Decision guide: reacting to session status events in Claude Managed Agents**

Four `session.status_*` events describe where a Claude Managed Agents session stands. Each one calls for a different client reaction.

| Event | Meaning | Sensible reaction |
| --- | --- | --- |
| `session.status_running` | The agent is actively doing work | Keep reading events |
| `session.status_rescheduled` | A retryable error occurred, and the session is (re)scheduling, ready for the orchestration system to pick up | Keep reading, since the session has not ended |
| `session.status_idle` | The agent stopped and awaits input | Inspect `stop_reason` |
| `session.status_terminated` | The session ended and is irreversibly unusable | Stop sending it work |

**If you see idle,** three causes are possible. The agent may want a `user.message` to continue. It may be blocked until you send a `user.custom_tool_result` or a `user.tool_confirmation`. It may also be paused because the session hit its budget cap. The `stop_reason` attached to the event separates these cases.

**If you see terminated,** do not assume a failure. The event fires when a session completes as well as when it ends on an error. Errors that occur during processing have their own event, `session.error`.

**If you see `session.thread_status_idle`,** you are looking at a thread's status. Thread transitions come as `session.thread_status_running`, `session.thread_status_idle`, `session.thread_status_rescheduled` and `session.thread_status_terminated`, and the idle one has a `stop_reason` of its own. Multiagent sessions produce most of these events. A single-agent session is not exempt, though: its primary thread emits `session.thread_status_idle` when it pauses at a session budget.